A business with less than 3 months of sales data gets industry seasonality benchmarks for its category, for example retail, services or e-commerce, as a fallback. The analysis itself looks for 3–5 top performers ranked on the metric the owner picked and 3–5 slow movers that are candidates for holding or repositioning. It also marks what gained momentum in the last 30 days as trending up and what is losing momentum as trending down. Claude follows these instructions in the content-strategy skill of Anthropic's Small Business plugin.